**The wide layout appears in a narrow panel**

A logistics developer named Wen switches her route map to a three-column layout whenever Claude says the map has been expanded. Dispatchers complain that the three columns are crammed into a narrow panel beside the chat.

The map is an MCP App view, one rendered instance of the app's UI in Claude. Wen reads the current mode from the `displayMode` field of the host context. That field is valid to read, but its value is `fullscreen` in both Claude's side panel and full screen, so it can't tell those two places apart. It only separates them from the conversation, where the value is `inline`.

Wen should choose her layout from `hostContext.containerDimensions`, the container's size in pixels. The side panel opens at about half the chat area's width by default, and it can be as narrow as about 320 pixels.